# Questions about trusting a `Grep` count

These answers concern the `count` mode of the `Grep` tool in the TypeScript Agent SDK, whose result type is `GrepOutput`.

**What does `count` mode count?**
By default it reports how many lines match in each file. A line that contains the pattern three times adds one to that file's count.

**When does it count matches instead of lines?**
Both of these must be true: the call's `multiline` input is `true`, and the pattern is able to match a line break. In that case the unit changes from matching lines to matches.

**The call used `head_limit`. Are `numFiles` and `numMatches` limited to the listed entries?**
From Claude Code v2.1.208 they are not. In `count` mode both numbers are totals over the full result set, however many entries are listed.

**An older deployment shows smaller totals for the same search. Why?**
Before Claude Code v2.1.208, a `head_limit` or `offset` that truncated the listed entries truncated `numFiles` and `numMatches` as well. The Agent SDK's version tracks the Claude Code version it bundles, so check which SDK release that deployment installed.

**Can a total still fall short on a recent version?**
It can when the search doesn't finish. Check `timedOut`: when it is `true`, the search stopped early and the results may be incomplete. The field is optional and requires Claude Code v2.1.317 or later.

```typescript
function countNote(out: GrepOutput): string {
  return out.timedOut === true
    ? "search stopped early; count may be incomplete"
    : "no timeout reported";
}
```